A second-year law student is about to meet a man who arrived in the country years ago and is unsure where his case stands. She has never done this kind of interview and wants to know which topics to cover. Her clinic runs Claude for Law School Clinics, the legal-clinic plugin in Anthropic's claude-for-legal repository, whose `/client-intake` skill has an intake template for this practice area called `immigration.md`.

That template covers seven subjects: status, entry, prior applications, country conditions, family, criminal history and timeline. Like every template in the plugin, it gives the questions to ask in the order to ask them, plus notes on sensitive handling. For criminal history, the note is to explain to the client why the question is being asked. What the plugin produces remains a draft for student analysis and attorney review.